**Q: Which platforms have Claude's web fetch tool? Is it Claude API only?**

It reaches beyond the Claude API. The web fetch tool, which retrieves webpages and PDFs for Claude, is stable on four platforms: the Claude API, Claude Platform on AWS, Claude Models on Google Cloud (Anthropic managed), and Microsoft Foundry. It is offered there both with and without dynamic filtering, the feature where Claude runs code to filter fetched content before it enters context. One limit applies on Microsoft Foundry: deployments hosted on Azure support only the basic `web_fetch_20250910` version. For Claude Mythos Preview the list is shorter, with web fetch available on the Claude API and Microsoft Foundry.